A platform engineer at a streaming company maintains VCL for Fastly and keeps copying nearly identical blocks and retyping the same values. She would like to write the repeated parts once and have the final VCL generated from them.

XVCL addresses this. It is a VCL transpiler, a tool that turns XVCL files into VCL, and it has metaprogramming features such as loops, constants and macros. The Fastly Agent Toolkit, a plugin made by Fastly and listed in the Claude plugin marketplace, devotes one of its six skills to XVCL. The toolkit also has a skill for Falco, a tool for VCL linting, testing, simulation and formatting. Fastly's listing suggests a prompt that uses both tools: "Transpile my XVCL files to VCL and test them with Falco".